**Two questions that decide whether an egress follow-up applies**

Is the Claude Enterprise MCP tunnel stack already running, and did you add the forward proxy under `mcpServers` in the Helm chart's egress policy? When both answers are yes, a follow-up change is required, though only after each pod is shown to go through the proxy. That follow-up takes away the pods' direct route to Anthropic and is called finishing the egress policy on a running stack.